The Code of Conduct in Anthropic's GitHub repository anthropics/claude-for-legal, kept in the file `CODE_OF_CONDUCT.md`, opens with a commitment to provide "a welcoming and respectful environment for everyone who participates in this project." It says this holds regardless of age, body size, disability, ethnicity, gender identity and expression, level of experience, nationality, personal appearance, race, religion, or sexual identity and orientation.